Before hooks on a beta browser toolset driver (Anthropic Python or TypeScript SDK) are allowed to alter the input of a member, which is one browser operation. The hook is the part of an overridden `execute` that comes ahead of the parent call. Its place in the order is late: the URL policy, the file policy, and `confirm` have all finished when it starts. Whatever input the hook passes on is not examined again by the SDK.

```python
class AdjustingBrowser(MyBrowser):  # MyBrowser is your driver class
    def execute(self, context, name, input):
        input = adjust(name, input)  # your function; the SDK doesn't re-check this
        return super().execute(context, name, input)
```